**How to finish a Claude Code rollout and onboard developers**

These steps follow the configuration of managed settings, the organization policy that an administrator delivers from the Claude admin console, a mobile device management (MDM) system, or a file on disk.

1. **Verify the policy on a developer's machine.** Have one developer open Claude Code in a terminal and run `/status`. The **Status** tab lists setting sources, and the entry to look for is `Enterprise managed settings`.

2. **Clear access problems on your side.** A developer may report the message "You haven't been added to your organization yet." Check that you added this person by the method your provisioning mode requires, then check that your organization has a seat available.

3. **Send the written guides.** The Claude Code Quickstart walks through a first session from install to working with a project. Common workflows covers patterns for everyday tasks such as code review, refactoring, and debugging.

4. **Send the courses.** Claude Academy, at academy.claude.com, hosts two self-paced courses that cost nothing:
   - Claude Code 101: https://academy.claude.com/courses/claude-code-101
   - Claude Code in Action: https://academy.claude.com/courses/claude-code-in-action

5. **Point login questions to authentication troubleshooting.** Developers can try the common fixes themselves, beginning with `/logout` followed by `/login` to switch accounts.